**Confirming that Claude Tag stopped DMs from members without a Claude account**

To test a Claude Tag control that stops organization-billed DMs, have a Slack member who hasn't connected a Claude account send Claude a DM. With **Allow direct messages** off, Claude answers "Your Claude admin has disabled sending direct messages to Claude." With the restriction toggle on, or with the workspace's enable or respond switch off, Claude answers with a prompt to connect a Claude account. Nothing bills to your organization in either case.